# Workspace memberships of a service account in the Claude API

A service account in an organization can be a member of workspaces, and the Claude API exposes those memberships through List Workspaces For Service Account. The endpoint belongs to the beta organization part of the Claude API and is called as `GET /v1/organizations/service_accounts/{service_account_id}/workspaces`. It answers one question: which workspaces is this service account a member of?

## Shape of the response

The response body has two top-level fields. `data` is an array of `BetaServiceAccountWorkspaceMember` objects, one for each membership. `next_page` is a string that holds the cursor for the following page, or null. A sample entry carries `created_by_actor_id`, `implicit`, `service_account_id`, `type`, `workspace_id` and `workspace_role`, with `type` set to `"service_account_workspace_member"`.

Each entry reports the role as well as the workspace. The `workspace_role` field states the role that the service account holds in that particular workspace, and `workspace_admin` is one such value.

## Explicit and implicit memberships

Not every entry is an explicit membership. When the service account has no explicit membership in the default workspace, the endpoint still reports its implicit membership there. That entry is flagged `implicit: true`, and it comes first on the first page of results.

## Active and archived accounts

Memberships are returned only while the service account is active. After the account has been archived, a request sent without a `page` cursor gets an empty list instead of the former memberships. An empty `data` array for an archived account therefore says nothing about the workspaces that the account belonged to while it was active.